"Anchoring on Specific Numbers" is a heading in the statistical-analysis skill of Anthropic's data plugin (anthropics/knowledge-work-plugins). Under it, the skill warns Claude to be wary of false precision, which is stating a figure more exactly than the evidence supports. Its illustrative example is the forecast "Churn will be 4.73% next quarter", a sentence that implies more certainty than is warranted.